**Q: Which folder do I upload to my web host so MCP gateways can fetch the agent identity public keys from my self-hosted Claude Managed Agents setup? Just `.well-known`, under some subpath?**

Serve the whole `issuer-files` directory at the root of the issuer's hostname rather than under a subpath, and set the content type to `application/json`. This command produces it:

```bash
CMA_AGENT_IDENTITY__ISSUER=https://agents.example.com \
CMA_AGENT_IDENTITY__KEY_FILE=./agent-identity/signing-key.pem \
  ./cma-server export-issuer -out issuer-files
```

`CMA_AGENT_IDENTITY__ISSUER` is your issuer URL, the address where the public keys are published. `CMA_AGENT_IDENTITY__KEY_FILE` is the path to the signing key. The command writes the public keys into `issuer-files/.well-known/`, and gateways check your agents' signed tokens against those keys.